Every work item is refused for an organization that does not issue a per-session secret when it runs the OpenShell policy reference for Claude Managed Agents. The host needs a session token and obtains it by decoding a value whose format has no documentation. ARCHITECTURE.md in the `openshell-policy` directory of claude-quickstarts records this as an open point about that value, the work secret.